**Q: Our admin controls which plugins we get, and Human Resources isn't in my Claude Cowork yet. Am I blocked from drafting my team's performance reviews until it's approved?**

No, you can go ahead now. The Human Resources plugin is optional for this task. It supplies the `/performance-review` skill as a pre-structured starting point, but a plain prompt in Claude Cowork does the job without it. Skip the plugin step, put your career framework, review template, last cycle's reviews and team roster in one folder, and point Cowork at that folder. Then ask it to draft a review for each engineer in your framework, with evidence linked for every claim, flagging where your judgment is needed and leaving the rating unwritten.